# Worked example: a Claude Code script on Windows with no shell tool

**Setup.** Priya runs Claude Code from a script on a Windows machine that has Git Bash installed. She wants to stop Claude from pushing to the remote, so she passes these flags:

```text
--disallowedTools Bash --output-format json
```

**Problem.** Claude has no shell tool to work with, and stderr shows no warning.

**Diagnosis.** With `--output-format json` or `stream-json`, and in background sessions, Claude Code sends this kind of warning to the debug log in place of stderr. The same routing applies to the warning about a wildcard before the rest of a command in a `Bash` allow rule. Priya reruns with `--debug`, opens `~/.claude/debug/<session-id>.txt`, and finds:

```text
Denying Bash also turns off the PowerShell tool, so Claude has neither. To use PowerShell, set CLAUDE_CODE_USE_POWERSHELL_TOOL=1.
```

Her flag removed the entire Bash tool, and on Windows with Git Bash installed that disables the PowerShell tool too. A bare `Bash` or `Bash(*)` deny rule in a settings file would have done the same. With text output in non-interactive mode she would have seen the message on stderr, and an interactive session would have put it only in the debug log.

**Fix.** Her goal is to block one command, so she replaces the bare `Bash` value in the same flag with the scoped rule `Bash(git push *)`. Claude keeps the Bash tool. The PowerShell tool remains off until she also sets `CLAUDE_CODE_USE_POWERSHELL_TOOL=1` or adds a scoped `PowerShell` permission rule.

**Alternative.** Had she wanted PowerShell only, she could have left Bash denied and set `CLAUDE_CODE_USE_POWERSHELL_TOOL` to `1` in her environment or in a settings file's `env` block.